# Code review: activating External Storage through Claude Platform on AWS

**The change.** A shell script calls Activate External Storage, the Claude API beta method that verifies a pending bucket in the organization's own cloud account and makes it available. The storage has `provider_config.type` set to `aws`, and the first draft expected an `estrg_` ID in `EXTERNAL_STORAGE_ID`.

**Comment 1: the ID.** On Claude Platform on AWS, storage of the `aws` provider type is identified by its bucket ARN, not by an `estrg_` ID. The shape is `arn:<partition>:s3:::<bucket_name>`, and the partition must be that of the bucket's region. The revised script builds it from two variables:

```bash
EXTERNAL_STORAGE_ID="arn:${BUCKET_PARTITION}:s3:::${BUCKET_NAME}"

curl https://aws-external-anthropic.$AWS_REGION.api.aws/v1/organizations/external_storage/$EXTERNAL_STORAGE_ID/activate \
    -X POST \
    -H 'anthropic-version: 2026-10-21' \
    -H 'anthropic-beta: efs-2026-10-01' \
    --aws-sigv4 "aws:amz:$AWS_REGION:aws-external-anthropic" \
    --user "$AWS_ACCESS_KEY_ID:$AWS_SECRET_ACCESS_KEY" \
    -H "x-amz-security-token: $AWS_SESSION_TOKEN" \
    -H "anthropic-workspace-id: $ANTHROPIC_AWS_WORKSPACE_ID"
```

**Comment 2: signing.** This part is correct. The request is SigV4-signed with `aws:amz:$AWS_REGION:aws-external-anthropic`, passes the access key pair through `--user`, and sends `x-amz-security-token` and `anthropic-workspace-id`.

**Comment 3: Anthropic headers.** Both values match the method's example requests. The `anthropic-beta` header, an array of `AnthropicBeta` values, carries `efs-2026-10-01`. The `anthropic-version` header is an optional string, here `2026-10-21`.

**Comment 4: failures.** Please print the response body on error. An HTTP 400 from this method can hold any of six values in `error.details.error_code`: `invalid_storage_arn`, `storage_verification_failed`, `grant_required`, `provider_not_allowed`, `organization_not_eligible` or `user_profile_not_found`. Logging the status alone would hide which one occurred.